**Rubric-only scoring in the hiring-screener skill**

Anthropic's small-business plugin, published in the GitHub repository anthropics/knowledge-work-plugins, includes a skill called hiring-screener. Its fair-screening guidance rests on one instruction to Claude: "Score only against the rubric." The rubric is the set of skills, experience and requirements stated in the job post, and nothing else enters the score.

The guidance gives two reasons. The first is legal. It states that screening decisions turning on age, sex, race, national origin, disability, religion or several state-protected characteristics are unlawful, and that a small-business owner without an HR department is the person most exposed and least equipped to defend such a decision. The second reason concerns the quality of the shortlist. According to the guidance, the strongest field hire in a trade often has the worst resume in the stack, so each point of score spent on presentation is a point not spent on whether the applicant can do the job.

Several of the exclusions that follow from the rule concern pay, records and personal preference. Current or prior salary is out because it perpetuates existing pay gaps and, the guidance says, is unlawful to ask about in many states. Arrest records, and convictions unrelated to the role, are heavily regulated, so the owner's counsel handles them and the skill does not. Judgments such as "culture fit," "vibe" or "seems like one of us" are excluded as the place "where unexamined preference hides."

The plugin's README adds that the plugin does not provide financial, tax, legal or HR advice, and that outputs should be reviewed by the owner and, where appropriate, a qualified professional.